**Q: When the upstream API returns a 404 or 429, what should my MCP tool tell the caller?**

It should give a clear, actionable message. The Node/TypeScript guide in the mcp-builder skill (anthropics/skills, for projects already on v1 of `@modelcontextprotocol/sdk`) uses a function `handleApiError(error: unknown): string`. It checks `error instanceof AxiosError` and, when `error.response` exists, switches on the HTTP status:

```typescript
switch (error.response.status) {
  case 404:
    return "Error: Resource not found. Please check the ID is correct.";
  case 403:
    return "Error: Permission denied. You don't have access to this resource.";
  case 429:
    return "Error: Rate limit exceeded. Please wait before making more requests.";
  default:
    return `Error: API request failed with status ${error.response.status}`;
}
```

Statuses 404, 403 and 429 have their own wording, while any other status is reported by number.